**When to ask an admin about Managed Agents access**

An organization's admin is the person to ask when creating a memory store or an agent fails for lack of permission. Such a failure appears as a permission error from `client.beta.memory_stores.create` or from `client.beta.agents.create`, both calls in the Claude Managed Agents beta. The admin can say whether Managed Agents has been turned off or whether the user's key carries a restriction. This advice comes from skill.md, the setup guide of the knowledge-wiki quickstart in the anthropics/claude-quickstarts repository.